**Q: I'm new to Apple development and keep seeing "Foundation Models framework" in Anthropic's material about Claude. What is it, and is it a lot of code?**

The Foundation Models framework belongs to Apple, and it gives developers native access to models from Swift. Its guided generation feature returns typed Swift values, meaning the model's output arrives as a Swift type that the app can use. Anthropic's June 8, 2026 announcement called the framework very easy to use and said it can return those typed values in as few as three lines of code. It appears in Anthropic's material because that same announcement introduced a Swift package for calling Claude through the framework.